The `supplier-quote-request` skill in Claude for Manufacturing defines a commodity as single source in either of two cases: its row in the approved-suppliers table is marked so, or it has exactly one approved supplier. Claude is told to flag this loudly and first, and to count it in code from the table rather than reading the note alone. The skill calls out the most serious version, where the only approved source is the supplier implicated in the triggering flag, and says to state that before the RFQ package.